**Q: How quickly should I expect an answer to a message sent mid-script? I want to pick a sensible spinner timeout.**

No fixed timing is promised. With async tools in Claude Managed Agents (beta, header `managed-agents-2026-04-01`), a `user.message` that lands while scripts are open can be handled in different ways. The agent may read it and respond before its scripts end, or it may read the message later. Its reply might be held up until one of the scripts gives output.

One case matters most for a spinner: if the agent starts a script or a wait in the same response as its reply, that reply might never reach you as an `agent.message` event. An interface that blocks until such an event appears could wait forever.